DuckDB Skills, the Claude Code plugin from the DuckDB Foundation, offers five kinds of skill according to its listing in the Claude plugin marketplace. It can read any data file, and it can attach DuckDB databases and query them. Two of its skills are searches: one covers the DuckDB/DuckLake documentation and the other covers past session logs. The fifth installs or updates DuckDB extensions.